**Does fallback credit exist on Microsoft Foundry, or only on AWS and Google Cloud?**

*Comparing hosting options for Claude before we commit.*

Microsoft Foundry has it. Fallback credit is in beta, with the header `fallback-credit-2026-07-01`, on all of these platforms:

- Claude API
- Claude Platform on AWS
- Microsoft Foundry
- Amazon Bedrock, including bedrock-runtime
- Claude Models on Google Cloud (Anthropic managed)
- Claude Models on Google Cloud (Google managed)

One difference matters for your comparison. Amazon Bedrock and the Google managed offering have no workspaces, so on those platforms the token that comes with a refusal is bound to your caller identity. Send the retry there with the same credentials as the refused request.